**I run a wet lab and have honestly never touched an AI tool. I assumed the AI Fluency for Scientists course was for bioinformatics people who already code. Should I skip it?**

No, you are part of the intended audience. AI Fluency for Scientists, a beta course on Claude Academy, is aimed at working scientists in the life sciences, and that covers bench, computational and clinical researchers alike. Bench scientists are named directly, so it is not a course only for computational people. It also requires no AI experience, so never having used an AI tool does not rule you out.